**What the result of `app.downloadFile` leaves out**

The result of `app.downloadFile`, the call that an MCP App uses to save a file from Claude, reports failure as `isError: true` without giving the reason. Four cases look the same: Claude refused the request, the user canceled, Claude closed the **Download file** dialog, or Claude couldn't start the download. The app can only say that the download didn't finish. One clue helps a developer: if no dialog appeared, the file types that Claude refuses are worth checking. Blocked extensions include `.exe`, `.bat`, `.js`, `.jar`, `.dmg`, and `.lnk`.